**How much setup does a daily coaching routine in Claude for Teachers take? I don't want to retype the same request every afternoon.**

In the example workflow called "Every Day at Four", the setup is one spoken brief. An elementary school teacher uses that single spoken brief to set the routine, and Claude then runs it every school day at four. Each run covers the same jobs: Claude reads the day's lesson from the teacher's TeachFX recording, says what worked and what to adjust, and drafts the plan for the next day. Because the routine recurs, the teacher does not have to repeat the request. Anthropic offers Claude for Teachers free to verified US K-12 educators.